Duplicate entries have piled up in a wine importer's inventory files, and a developer wants Claude to merge them and delete the extras in one pass. A wrong deletion would be hard to notice and harder to undo.

An Agent Skill (a directory of instructions in `SKILL.md` plus bundled scripts) can handle this with the "plan-validate-execute" pattern. Claude first writes what it intends to do in a structured format, here a list of merges and deletions. A script then checks that plan. Claude carries it out only after the validation step.

The pattern exists because Claude can make mistakes on complex, open-ended tasks, and checking the plan catches them early. It is meant for four cases: batch operations, destructive changes, complex validation rules and high-stakes operations. The inventory cleanup is both a batch and destructive, so it qualifies twice.